# How to build and send a request from a helper in anthropic-sdk-typescript

A helper, in the CLAUDE.md of anthropics/anthropic-sdk-typescript, is hand-written public code built on the generated client. These steps apply that file's request rules.

1. **Send what the caller passed.** Don't hoist, merge, reorder, default or drop parts of a request the caller built.
2. **Copy before changing.** A helper never changes a list or map that the caller passed, so it copies the list or map first.
3. **Leave validation to the API.** The API rejects media types, lengths and formats that it doesn't support, and the caller gets an actionable error. Keep client-side checks for things the API never sees, such as the size of a local file. If the client needs a cap for its own safety, make that cap configurable.
4. **Carry API output across raw.** When earlier output goes into a new request, pass the raw data. Rebuilding it from typed properties drops whatever this SDK version doesn't model.
5. **Omit by leaving the key out.** Don't send `null` for a value you mean to omit, because the API can treat the two differently. Treat an empty list as a real value and not as absent.
6. **Set each header by its kind.** A header that holds a list is appended to and de-duplicated, not overwritten. A header that holds one value is replaced, not appended to, so that it is never sent twice.
7. **Retry as the client does.** If the helper has a retry loop, it follows the client's rules: HTTP 408, 409, 429 and 5xx are retryable, delays have jitter, and delays are capped.